**Q: Our fund wants to start using Claude, and honestly nobody knows what to do first. Is there a recommended order?**

Anthropic's guide "The AI investment firm" gives five steps:

1. Pick one process, one the team already measures.
2. Record the baseline: how long the work takes today and how often it's right.
3. Build the eval and write the skill. The eval's test set comes from the team's real work, and the skill is the best practitioners' written account of how they do it.
4. Connect the systems and name the owners.
5. Move up a stage when the evals say so.

Once the fifth step is reached, the guide says to pick the next process.